When a Compliance Access Key (`sk-ant-api01-...`) or an Admin API key (`sk-ant-admin01-...`) is sent to the Claude Compliance API, two separate checks can fail. The key may authenticate and still lack the scopes that the endpoint accepts, which produces 403 Forbidden. The key may also fail to authenticate at all, because its value is wrong or it has been deactivated or has expired. Clients detect that second case by the status 401 Unauthorized together with an `error.type` of `authentication_error`.